**How do I tell which part of my request caused `thread_unsupported_request`, and what if the answer is something my code has never seen?**

Look at `error.details.unsupported`. When a Message Threads (beta) request to the Claude Messages API fails with a 400 and `error_code` `thread_unsupported_request`, that field names the offending feature, though it isn't always present. You can then remove the feature and keep the thread, or keep the feature and send the request without the `thread` field. One example of this error is a fifth `cache_control` breakpoint, since a request with `thread` carries at most 4.

Give your handler a default case: for any `unsupported` value it doesn't recognize, drop `thread` and send the full conversation as an ordinary Messages request.